# Code review: handling a `resources/list` result in an MCP client

This TypeScript function comes from a Model Context Protocol (MCP) client that targets protocol version 2026-07-28. It receives the `result` object of a `resources/list` response, and `cache` is the client's own map.

```ts
function store(serverUrl: string, result: any) {
  if (!result.resultType) throw new Error("bad result");
  cache.set(serverUrl, { result, expires: Date.now() + result.ttlMs * 1000 });
  return { resources: result.resources, done: true };
}
```

**Missing `resultType`.** The field tells a client how to parse the result, and servers implementing 2026-07-28 MUST send it. Servers on earlier protocol versions do not include it, and in that case the client MUST read the absent field as `"complete"`. Throwing an error breaks that backward compatibility.

**Wrong unit.** `ttlMs` is already in milliseconds, so the multiplication keeps entries a thousand times too long. A positive value is the number of milliseconds for which the result SHOULD count as fresh after receipt. A value of 0 means the response SHOULD be considered stale at once, and the client MAY re-fetch on every use.

**Shared cache key.** The key ignores `cacheScope`. A `"private"` response MAY be reused only within the same authorization context, and caches MUST NOT cross contexts. Two access tokens need two caches.

**Pagination ignored.** `done` is always true. If `nextCursor` is present, more results may exist. The token is opaque and marks the position after the last returned result.

In the revision, `authContext` is the client's own identifier for an authorization context:

```ts
function store(serverUrl: string, authContext: string, result: any) {
  const resultType = result.resultType ?? "complete";
  const key = result.cacheScope === "public"
    ? serverUrl : `${serverUrl}|${authContext}`;
  if (result.ttlMs > 0)
    cache.set(key, { result, expires: Date.now() + result.ttlMs });
  return { resultType, resources: result.resources,
           done: result.nextCursor === undefined };
}
```